**Which Claude Code tool asks the user to pick from options**

When Claude needs the user to choose among listed options in Claude Code, it can present as few as one and as many as four multiple-choice questions. Every question arrives with its text in `question`, a brief `header`, and choices in `options`, where each choice pairs a `label` with a `description`. Only the `multiSelect` flag is marked optional. A hook (a user-defined handler that Claude Code runs at a lifecycle event such as `PreToolUse`) finds these items in the `questions` array of the tool input. The tool that carries them is `AskUserQuestion`.